A field office at Anders's construction company reports that long conversations in Claude Desktop on third-party (3P) stall with `API returned an empty or malformed response` when the session tries to summarize itself, a step called compaction. Anders runs the LLM gateway and wants to know which system is to blame.

The message concerns the summary request that Claude Code resends with `stream` set to `false` after certain streaming failures. That request got a success status but a body that wasn't a Messages API response. Anders searches the gateway's logs for this non-streaming request. If it is there, he checks what the gateway returned for it. If it isn't in the logs, something in front of the gateway answered it, such as a proxy, a firewall, or a sign-in page. His search finds no entry, so he examines the office's proxy next.